What a member types into certain searches travels in the request URL, which means a log outside the organization's key might capture it. Search boxes that look up projects, artifacts, or members by name work this way. Another gap concerns specific records that Anthropic can preserve in three narrow cases. Both are exclusions from customer-managed encryption key (CMEK) coverage on Claude Enterprise.